A developer building an interface with a panel for the model's reasoning will find nothing to put in it under the default settings of Claude Haiku 5.5, which leaves thinking text out of its responses. Summaries of the thinking are available on request. The setting that turns them on for Claude Haiku 5.5 is:

```
display: "summarized"
```

What comes back is a summary of the thinking.